A subagent should be able to validate a piece of work without being handed the full context behind it. Anthropic treats the existence of such places in a workflow as a condition to check before a team adds multiple coordinated agents, because verification by nature needs minimal context transfer between agents. The condition, that clear verification points exist, is the third and last check listed in Anthropic's January 23, 2026 article "Building multi-agent systems: When and how to use them."